**Java: `allowedHosts` includes the Claude API. Is that the last step?**

*I thought of the host list as the only gate. Once `api.anthropic.com` is on it, my Managed Agents sandbox code can call Claude freely, right?*

That setting is where the restrictions begin to matter. In Claude Managed Agents (beta), the Claude API restrictions on `limited`-networking cloud sandboxes apply when two things are true: the host list lets sandbox code reach `api.anthropic.com`, and that code calls the Claude API. An allowed host makes the API reachable, but the API can still reject the call based on what it does and which organization owns its key. The setting is spelled `allowedHosts` in Java and PHP, `AllowedHosts` in C# and Go, and `allowed_hosts` otherwise.